Whether SSO login is enforced for an organization after someone switches SSO on or off can be read from the Claude Compliance API activity feed. The answer is a boolean named `enabled`, which reflects enforcement once the change is in place. It belongs to the activity of type `org_sso_toggled`. To list only those activities, filter the feed by type:

```
GET /v1/compliance/activities?activity_types[]=org_sso_toggled
```